**Q: A reviewer told me an eval commit is incomplete without the `traces/` folder. We built ours with `/claude-api build-eval`. Is she right?**

Not as a general rule. The `traces/` directory under `.claude/hillclimb/<flow>/` holds the transcripts from running your Claude app on the eval cases, and it counts as bulk output. The recommended commit leaves it out and keeps the runner, the inputs, the grader and the rest of the flow directory. Adding `traces/` is only worth it when the transcripts themselves are evidence that you want in the repo. If your reviewer wants to read in the repo what the app said on each baseline case, that qualifies, and the option to pick is "Commit the eval and transcripts".